**Severity-scored classification outside the Claude API**

Teams that run Claude Code through Bedrock, Vertex AI or Foundry, or that have telemetry disabled, may ask whether they get the defaults used on the Claude API, severity-scored classification among them. For the classifier in auto mode, the answer became yes on August 19, 2026. Claude Code 2.1.236 improved auto mode so that its classifier applied the Claude API defaults in each of those setups.